A baker who starts her first dough at four in the morning spends her evenings planning the next day's batches in a chat with Claude. By the time the plan is settled she is tired, and she often forgets to pick up her phone and set the wake-up time she just agreed on. She wants the alarm to come out of the conversation itself.

Superclock answers that. It is a plugin listed in the Claude marketplace, and its description reads: "Real alarms on your iPhone, set from a conversation." The alarm is an actual alarm on her iPhone, created through the chat. To use it, she opens the Superclock page in the Claude marketplace and selects "Add to Claude."